# How to validate a zipped plugin marketplace with curl

These steps check whether a plugin marketplace (a directory with a `marketplace.json` file that declares plugins) would synchronize into claude.ai, without connecting or storing it. They use the Validate Plugin Marketplace Archive endpoint of the Claude Plugins API. That API is for Claude Enterprise organizations only, and it excludes Claude Platform (Claude Console) organizations and organizations with HIPAA readiness enabled.

**1. Get a suitable key.** You need an Admin API key that has the `read:plugins` or `write:plugins` scope. A key with only `read:org_audit` or `read:compliance_org_data` does not get access.

**2. Build the archive.** Zip the marketplace directory with DEFLATE or STORE compression and keep the file at 32 MB or less. The directory's contents can sit at the root of the zip, or inside one wrapping folder, which is the layout that a Git host's download produces.

**3. Choose headers.** The `anthropic-beta: ce-plugins-2026-09-01` header is accepted but optional. If you leave it out, as the request below does, you must send `anthropic-version`.

**4. Send the form.** The form-data body has exactly one field, `archive`, sent as a file part with a filename.

```bash
curl https://api.anthropic.com/v1/organizations/plugin_marketplaces/validate_archive \
    -H 'Content-Type: multipart/form-data' \
    -H 'anthropic-version: 2026-10-21' \
    -H "Authorization: Bearer $ANTHROPIC_API_KEY" \
    -F 'archive=@/path/to/archive'
```

**5. Handle request errors.** A 400 comes back if the part has no filename, if there is a second archive part, or if the form carries any other field. An archive over 32 MB gets a 413.